**Q: I've used `client.messages.create()` in the Anthropic Python SDK for ages, so I figured Skills was just one more argument. Now I get `TypeError: Messages.create() got an unexpected keyword argument 'container'`. Why?**

The regular `client.messages.create()` doesn't support `container`, the parameter that names the skills to load. As of the October 2025 Claude Cookbook notebook "Introduction to Claude Skills", Skills is a beta feature, so the fix is to call `client.beta.messages.create()` and pass the `betas` list:

```python
response = client.beta.messages.create(
    model="claude-sonnet-4-6",
    max_tokens=4096,
    container={"skills": [{"type": "anthropic", "skill_id": "xlsx", "version": "latest"}]},
    tools=[{"type": "code_execution_20250825", "name": "code_execution"}],
    messages=[{"role": "user", "content": "Create a quarterly sales report Excel file with revenue data and a chart"}],
    betas=["code-execution-2025-08-25", "files-api-2025-04-14", "skills-2025-10-02"],
)
```

Keep the code execution tool in `tools` when you switch, since a Skills request requires it.